The demo for a community garden's plot-management assistant went well: a member asked to reserve a bed, Claude requested the one function on offer, and the code ran it. Now the committee wants real members to use it, and the developer needs to know what separates the demo from something shippable.

Anthropic's "Build a tool-using agent" tutorial covers that distance on the Claude API. Its production-shaped agent exceeds a single hardcoded tool call in three respects:

1. **Multiple tools.** The `tools` array holds several definitions, and the code dispatches on the name in each `tool_use` block, the block through which Claude requests a call.
2. **Parallel calls.** One response may hold several `tool_use` blocks, and each gets its own `tool_result`.
3. **Errors.** A failing tool returns its message with `is_error: true` instead of crashing the program.

The garden assistant needs all three before launch.